**Before our Claude file-editing feature ships, which risks does my application own? I'm using the text editor tool through the Messages API.**

Four of them sit with your code, because the text editor tool (`str_replace_based_edit_tool`, type `text_editor_20250728` for Claude 4 and later models) is a client-side tool that runs in your environment.

1. **Security:** the tool has access to your local filesystem, so put proper security measures around it.
2. **Backup:** always back up important files before you allow edits to them.
3. **Validation:** check every input Claude sends, so that no unintended change gets through.
4. **Unique matching:** a `str_replace` command swaps one string for another, and each replacement must match exactly one location in the file, which avoids unintended edits.